**Agents and direct calls on Claude Platform on AWS: same thinking support?**

*Half our stack uses the Messages API and half uses Managed Agents, all on Claude Platform on AWS. Do I need two compatibility lists for adaptive thinking?*

One list covers both. On Claude Platform on AWS, adaptive thinking, in which Claude decides per request whether and how much to think, is available through the Messages API and Managed Agents on the same models:

- Claude Fable 5.2, 5.1 and 5
- Claude Opus 5.6, 5.5, 5, 4.8, 4.7 and 4.6
- Claude Sonnet 5.6, 5.5, 5 and 4.6
- Claude Haiku 5.5

No Claude Mythos model is listed for this platform. The two APIs differ in how thinking is enabled: it is always on in Managed Agents, and the Messages API controls it with the `thinking` setting.